An electrician who employs a few apprentices saw two warnings about timekeeping earlier and decided to leave them alone for now. When the final prompt mentions them again, he wonders why he is being reminded of something he already settled.

The reminder is deliberate in the payroll-prep skill of Anthropic's Small Business plugin. Flags are the problems attached to a person's block on the run sheet, such as a clock-in with no clock-out. The skill acknowledges that flags still open at the end mean the owner chose to leave them. It tells Claude to state the count in the approval question anyway, because that is the owner's last chance to change their mind before the sheet becomes a paycheck. The sample question shows where the count goes:

> 5 people, 230 hours, USD 10,652 out on March 20, with 2 flags still open. Stage it?